Five services at a property-rental company share one Claude API client library, and an engineer is adding a switch that turns any outgoing request into a "prime the prompt, skip the answer" call. Some services fail as soon as the switch is on.

The switch sets `max_tokens: 0`, which pre-warms the prompt cache: the API runs prefill, writes the cache at the `cache_control` breakpoint and returns `content: []`. It returns an `invalid_request_error` when the request has any of these:

- `stream: true`
- `thinking.type: "enabled"` (extended thinking)
- `output_config.format`
- `tool_choice` of `{"type":"tool"}` or `{"type":"any"}`
- placement inside a Message Batches request

The switch should remove the first four and send the call outside Message Batches. It should keep adaptive `thinking` and `effort` values as the service sends them, because a pre-warm with different settings can write an entry that real traffic never hits.